**Question.** Is `stream.text` a string? I figured it held Claude's whole reply, so I was going to assign it to a variable and display that. Using the Anthropic Ruby SDK.

**Answer.** Treat it as something you loop over. On a stream returned by `client.messages.stream`, `stream.text` is iterated with `.each`, and the block receives the text pieces of Claude's streamed response:

```ruby
stream = client.messages.stream(
  model: :"claude-opus-5-6",
  max_tokens: 64000,
  messages: [{ role: "user", content: "Name three Ruby gems" }]
)

stream.text.each { |text| print(text) }
```

One warning applies: `stream.text` yields nothing once the stream has been consumed. Run this loop before calling `stream.accumulated_message`, the helper that waits for the stream to end and returns the message with its content blocks and final usage.